**Q: I've already written several actions and listeners for the Claude Agent SDK email agent demo. Will the UI state system force me to rewrite them?**

No rewrite is needed. The migration path in the UI State and Components Specification for the email agent in anthropics/claude-agent-sdk-demos is backward compatible: existing actions and listeners continue to work, and all new features are additive, with no breaking changes.

The proposed TypeScript types reflect this. `ActionContext` and `ListenerContext` keep their existing properties and gain a new `uiState` property. The result types gain an optional field:

```typescript
interface ListenerResult {
  executed: boolean;
  reason: string;
  actions?: string[];
  components?: ComponentInstance[]; // NEW
}
```

`ActionResult` gets the same optional `components` field, so results that omit it remain valid.